**Parser crashed on an unexpected `thinking` block. Claude Sonnet 5.5, `"thinking": {"type": "between_tools"}`. Did the API ignore my setting?**

The setting is working, and the parser needs to accept those blocks. Under `"between_tools"`, Claude Sonnet 5.5 skips thinking before it responds, but it still writes notes between tool calls. These notes are called progress updates, and the Claude API returns them as `thinking` blocks that hold summary text.

Handle them in two steps. Let your parser read `thinking` blocks even when thinking is off for this model. Then, when you send the turn back to the API, include those blocks exactly as you received them, together with the rest of the turn. Don't edit or drop them.